An engineering manager, Sofia, wants her team's coding work to happen on the department's Linux servers, which have the right toolchains. So far she has relied on reminders in chat, and people keep starting Claude Desktop sessions on their laptops.

Her administrator can set `disableDesktopLocalSessions` to `true`, which turns off Claude Desktop Code sessions that run on the device. One check comes first. The `sshHostAllowlist` that applies on the device, which lists the hosts allowed for SSH remote sessions, must allow the hosts that users need. If SSH remote sessions are off too, users can start neither a local session nor an SSH one.

In a configuration delivered through device management, the two keys sit alongside the other Claude Desktop settings:

```json
{
  "sshHostAllowlist": ["*.dev.example.com"],
  "disableDesktopLocalSessions": true
}
```